**Why does my boolean parser choke on `cli_op_permissions_enabled`?**

The name ends in "enabled", so I typed it as true/false like the other settings in the Compliance API activity feed.

Despite the suffix, this one isn't a boolean. Within a `claude_user_settings_updated` activity from `GET /v1/compliance/activities`, a `cli_op_permissions_enabled` update records a change to the CLI operation permissions setting, and its values are maps of strings. `previous_value` holds the setting immediately before the change, and `current_value` holds it immediately after.

Both fields are optional and can be null, so type them as a nullable map with string values and allow for their absence. Keep it separate from `mcp_tools_enabled`, which also uses maps but with boolean values.